An engineer adding a new helper to the Anthropic Ruby SDK wants requests to record that her helper was used, so she assigns the telemetry header directly. A value that another helper had placed there disappears. CLAUDE.md in `anthropics/anthropic-sdk-ruby` says the helper-telemetry header is a set: code should append to it and de-duplicate through the existing merge helper rather than overwrite it. She switches to that merge helper.

While inspecting the traffic, she also notices that header names are capitalized differently from how she typed them. The same guidance accounts for this. Header names compare case-insensitively inside the SDK, but `Net::HTTP`, on which the gem's own transport is built, re-canonicalizes their casing on the wire. The casing she wrote in Ruby is therefore not necessarily the casing that gets sent.